**Claude Marketplace**

Claude Marketplace is an Anthropic offering that puts three categories in one place. The first is connectors and plugins, the second is Claude-powered agents and products, and the third is service partners. Anthropic announced its availability in a Claude changelog entry titled "Claude Marketplace is now available," which was filed under the product Claude and the feature Plugins.